**Declaring mandatory fields, optional fields and descriptions in Ruby**

Suppose Claude's answer must always contain a floating-point value and may also contain a text explanation. In the Anthropic Ruby SDK, the first is written `required :value, Float` and the second `optional :reason, String`, to which `doc:` can add a field description. To describe the model as a whole, put a line such as `doc "some famous numbers"` in the class body. These declarations belong in a class that inherits from `Anthropic::BaseModel`, which is then passed to `output_config` for structured outputs.

```ruby
class FamousNumber < Anthropic::BaseModel
  doc "a famous number"

  required :value, Float
  optional :reason, String, doc: "why is this number mathematically significant?"
end
```